**Design check: a bootstrap script that provisions resources from inside the sandbox**

*I've built orchestrators for years, and my instinct is to have the first Managed Agents session run a setup script that updates the environment, creates a deployment and stores a vault credential. The cloud sandbox uses `limited` networking with `api.anthropic.com` allowed. Any objection?*

Yes: those steps run into the Claude API restrictions on limited sandboxes in Managed Agents (beta). The restrictions matter when sandbox code creates or updates agents, sessions, environments or deployments, saves vault credentials, or changes memory stores through API calls. A call on the restricted list returns a 400, 403 or 404 error. Put the affected provisioning calls outside the sandbox. A clean trial run doesn't clear the design, because some errors reach sandboxes in stages.